`environment_archived_error`, `vault_archived_error` and `vault_not_found_error` are examples of unrecoverable session-creation errors for a scheduled deployment in Claude Managed Agents (beta). When a trigger meets one, it records a failed run and pauses the deployment, and `paused_reason.error.type` on the deployment mirrors the run's `error.type`. To recover, fix the referenced resource or update the deployment to use another one, then unpause with `POST /v1/deployments/{deployment_id}/unpause`.